**Comparison: Claude in Chrome and Claude for M365 as ways to use Cowork**

Cowork is a mode of Claude, from Anthropic, to which users delegate multi-step work. It has tools for gathering context from a user's existing tools, from the browser, and from documents. Anthropic's webinar "Cowork Workshop: Foundations" has a learning goal titled "Use Cowork wherever your work lives," and two products appear under it: Claude in Chrome and Claude for M365.

| | Claude in Chrome | Claude for M365 |
|---|---|---|
| Use given in the webinar | Web apps and dashboards | In-document editing |
| Where the work sits | In web apps and dashboards | In Word, Excel, PowerPoint, and Outlook |
| Learning goal it falls under | Use Cowork wherever your work lives | Use Cowork wherever your work lives |

**What they share.** The webinar covers both products for one reason, which is to use Cowork in the place where the work already is.

**How they differ.** Claude in Chrome is matched to a kind of destination, namely web apps and dashboards. Claude for M365 is matched to an activity, editing inside the document, and to four named applications. Someone whose work is in a dashboard would look to Claude in Chrome, while someone revising a file in Word or Excel would look to Claude for M365.